# Questions about data handling on Claude Platform on AWS

Claude Platform on AWS is Anthropic's API platform, operated by Anthropic and reached through an AWS account.

**Who processes prompts and responses?**
Anthropic is the data processor for inference inputs and outputs, and Anthropic's data use terms apply to customers. AWS processes billing and identity metadata under the marketplace model.

**Which retention policy applies?**
The policy is identical to that of the first-party Claude API.

**Is Zero Data Retention offered?**
Yes, Zero Data Retention (ZDR) is available on request. An organization has it enabled by contacting its Anthropic account representative.

**Once ZDR is in place, does it cover all models?**
It might not. A group called Covered Models, which includes Claude Opus 5.6, requires 30-day data retention. The exception is an organization that qualifies to use those models under ZDR, and the account representative is the person to ask. An organization that does not qualify can keep workloads that need ZDR on a model without the 30-day requirement.

**Can inference be held to one geography?**
Setting `inference_geo` on a request pins that request's inference to a specific geography. The parameter applies request by request.

**What if AWS has to be the only data processor?**
Claude Platform on AWS does not fit that requirement, because Anthropic processes the inference data. Organizations that need AWS as sole processor, or that require FedRAMP High, should use Claude in Amazon Bedrock. There AWS is the operating party and the service runs wholly on infrastructure that AWS controls.